`upstream credential resolved` is the log message to look for after you change the inference provider settings and restart a self-hosted Claude Managed Agents server. For Amazon Bedrock, the line reads:

```text
level=INFO msg="upstream credential resolved" provider=bedrock
```

It says that the server found a credential for the provider. The line is no proof that your account has a model enabled. A missing model shows up as a `session.error` on the first turn that uses that model.